A backend engineer at a ticketing company is exposing the events system to the shared agent. His plan is one function per endpoint, each returning a polished sentence, with a one-word label for each.

The tool-shipping checklist in `CONTRIBUTING-skills.md`, a template from Anthropic's single-agent-loop-kit, points him to a different design. A tool is a function that the agent can call. The first item says, "It does one thing a user wants, not one thing an API offers." The checklist also says that a tool returns raw data. Its description must say when to use it and must not overlap with another tool's.

He therefore starts from what a customer wants, such as finding seats for a show, and builds one tool for that. It returns the raw results, and he checks its description against the existing tools.